Helm's `chart reference digest mismatch` message can halt the install of an MCP tunnel stack in Claude Enterprise. The error includes the registry's digest, but that value can belong to a chart that was replaced, so don't paste it into your command. Look at the chart version and the digest that you typed, and compare both with your own records or with the MCP tunnel releases list. When both turn out to be correct, contact your Anthropic account team.